Market intelligence from IDC and technology sourcing, both grounded in live IDC data, are how the Claude marketplace describes the one item it shows as included with the IDC Quanta plugin, which is available only with an IDC subscription. That item appears in the listing's "What's included" area under the identifier `idc-quanta`.